The MIT-to-Apache 2.0 relicensing of the Claude API SDKs and the `ant` CLI takes effect with their first releases for API version `2026-10-21`. It asks nothing of your application code, and no code edits follow from the license itself. One follow-up exists, and it is conditional: if you keep track of the licenses of your dependencies, change the entries for these packages to the Apache License, Version 2.0. Earlier releases remain under the MIT License.